**Sandboxes lose their connection after a Helm upgrade**

A travel-booking company upgraded self-hosted Claude Managed Agents on Kubernetes from 0.17.0 to 0.20.0, passing `--reuse-values` to Helm as its script always does. Afterward, sandboxes doing fare research sometimes lost all outside access at once.

A likely cause is the memory limit on the egress gateway, which carries the sandboxes' outbound traffic. Below `1Gi`, the gateway can exhaust its memory, and the sandboxes behind it get cut off.

Teams coming from 0.17.0 or earlier need to set the limit explicitly in two cases: when they pass `--reuse-values`, and when their sandbox values file holds a smaller limit. The setting is `egress.gateway.resources.limits.memory`:

```yaml
egress:
  gateway:
    resources:
      limits:
        memory: 1Gi
```

The travel company falls in the first case, so it sets this value and applies it.